**A 400 error, or leftover rows, when hiding former users**

Two surprises can follow when a Claude Enterprise integration carries its deleted-user option from the legacy per-user reports into the beta Usage and Cost Analytics API. The first is a 400 response, caused by omitting `group_by[]=actor`, which the option depends on. The second is seeing `actor: null` rows and non-user identities still present. That is expected, because only user actors whose `deleted` field is `true` get filtered out by `exclude_deleted_users`.